The Conversations & SMS for GoHighLevel plugin is one of the MakeBox plugins for GoHighLevel, and its Claude marketplace listing describes how MakeBox's plan applies to it. The listing says: "One MakeBox plan covers all the tools and all MakeBox plugins for GoHighLevel." Under that statement, the same single plan extends to every MakeBox tool for GoHighLevel and to each MakeBox plugin for it, this one included.